**Is a default-workspace spend limit a reliable hard stop?**

*Before I depend on it: we run everything in the default workspace, including playground experiments and some agents. Will a spend limit there cover all of it?*

Don't count on that. A spend limit on the default workspace might not count or stop some of the usage in it, including:

- Usage from the Claude Console, such as playground
- Claude Managed Agents sessions
- Claude Code or Claude Desktop usage when a member signs in with a Claude Console account and uses the default workspace

Your organization's spend limit does apply to all of this usage, so that is the limit to rely on for it. On Claude Models on Google Cloud (Anthropic managed) and Claude Platform on AWS, the default workspace has no spend limit option at all.